The Grasp connector for Claude includes five tools beyond its table tools. Two handle lookups: `grasp_search_contacts` for contacts and `grasp_get_company` for companies. Two deal with jobs: `grasp_check_job_status` and `grasp_cancel_job`. The last, `grasp_read_docs`, is for documentation. Grasp is a private-market research connector listed in the Claude marketplace, and its listing mentions pulling company profiles or decision-maker contacts among its uses.